A DevOps engineer is tired of pasting long secrets into shell profiles and tracking who holds a copy. He already signs in to Azure from his terminal every morning and would like his coding assistant to ride on that identity.

Microsoft Entra ID authentication for Claude Code on Microsoft Foundry works this way. He leaves both `ANTHROPIC_FOUNDRY_API_KEY` and `ANTHROPIC_FOUNDRY_AUTH_TOKEN` unset. Claude Code then gets tokens through the Azure SDK default credential chain, so there is no API key to store. The chain supports a variety of methods for authenticating both local and remote workloads.

On his local machine, he signs in with the Azure CLI:

```bash
az login
```

His identity also needs the appropriate Azure RBAC roles. If an old key or token export is still in his profile, he removes it so that both variables are unset.